**Twenty record lookups suit a script, and a confirm-each-step tool does not**

Looking up 20 records or checking 50 endpoints spreads one operation over many items. A bulky result can often be filtered, aggregated or summarized before Claude sees it. A research agent may spend most of its effort querying repeatedly and filtering what returns. Each of these strongly favors programmatic tool calling on the Claude API, in which Claude's code makes the calls through code execution version `code_execution_20260120` or later. The fit is weak when a tool needs the user's immediate feedback between one call and the next.